**Retiring a hand-made port relay**

In a bakery chain's back office, tablets call an ordering agent that runs on the Docker Compose stack for self-hosted Claude Managed Agents. The tablets couldn't connect at first, so the developer wrote a small relay script that forwards traffic into the Docker host, and it keeps crashing.

The relay is unnecessary. The Compose stack publishes the server's API port, 8400, on the Docker host's loopback address, `127.0.0.1`, which explains the failed connections. To publish the port on another address, set `CMA_PUBLISH_ADDRESS` in the stack's `.env` file to that address.

The Docker version matters as well. Run Docker Engine 28.3.3 or later: under some earlier releases, machines on the host's local network can reach a port that is published on loopback, so the default would not keep the port local.